For a weather briefing used by sailing clubs, an agent fetches readings from five buoys and then compares them. Once old tool output starts being removed automatically, only three readings remain visible at comparison time.

That number comes from the `keep` option of `clear_tool_uses_20250919`, the tool result clearing strategy in Claude API context editing (beta header `context-management-2025-06-27`). `keep` sets how many recent tool use/result pairs are left after clearing, and its default is 3 tool uses. The API removes the oldest tool interactions first and preserves the newest, so raising the value to 5 retains the latest full round of buoy lookups:

```python
context_management={
    "edits": [
        {
            "type": "clear_tool_uses_20250919",
            "keep": {"type": "tool_uses", "value": 5},
        }
    ]
}
```

This Python setting takes effect only when clearing activates, which by default happens once the prompt exceeds 100,000 input tokens.